A second-grade teacher often finds that worksheets leave too little room for large, early handwriting, and that lines get in the way when children draw their math thinking. He asks how answer space is decided in Word worksheets.

On the Word path of the `k12-lesson-differentiation` skill (anthropics/k12-teacher-skills), writing space comes from `workspace` blocks in `differentiation.json`. They render as open whitespace sized by grade automatically: lower grades get much more room, K–5 prose answers get ruled lines, and math work space stays open for drawing.

The `height_pt` field is set only when a task needs more than the default. The ranges are 130–150 for full written explanations and exit tickets, and 90–110 for short extension questions:

```json
{"type": "workspace", "size": "large", "height_pt": 140}
```